**An optional parameter with two allowed values in Go**

Consider a weather tool where the place must always be given but the temperature unit may be skipped, and only Celsius or Fahrenheit is acceptable. The Claude Go SDK's beta tool runner, which loops over tool calls for you, reads these rules from struct tags. Leaving a keyword out keeps the unit optional, while listing the choices one by one restricts it. The keyword that forces a value is `required`, and the repeated entry is `enum=`.

```go
type GetWeatherInput struct {
	Location string `json:"location" jsonschema:"required" jsonschema_description:"The city and state, for example, San Francisco, CA"`
	Unit     string `json:"unit,omitempty" jsonschema:"enum=celsius,enum=fahrenheit,description=Temperature unit"`
}
```